Mixpanel receives Claude OpenTelemetry (OTel) traces and ties them to your users. It is one of the partners that Anthropic names for tracing with the Claude API and the Anthropic SDK, where a trace means the full record of one request through your system. Like the other partners, Mixpanel is a platform that accepts the OpenTelemetry Protocol (OTLP), which is the condition for receiving these traces.